**``Invalid `signature` in `thinking` block``: two meanings**

The clause ``Invalid `signature` in `thinking` block`` begins two different Claude API 400 errors, and the next sentence tells them apart. If "The block is bound to a different conversation" follows, history was edited after the block was produced, on a model such as Claude Opus 5.6. If no such sentence appears, the signature was tampered with. The tampered case is a 400 every time, and no `prefix_mismatch_behavior` setting changes that, whether `"drop_block"`, `"error"` or unset.